The Box Agent's financial summary flow begins when a user asks for a slide summarizing a company's financial position. As Anthropic's Box case study describes it, the agent searches the user's Box folders, finds the previous quarterly report and recent monthly updates, and pulls the relevant figures. It returns a formatted draft slide with the initial work done, ready for the team to add insights. If the user then requests the same output as a spreadsheet, the agent reuses what it already found.